Yuki maintains a message-search results list that appears inside Claude. She wants each result row to have only the faintest lift, and the shadows she has tried all look too heavy.

Her list is an MCP App, an interactive interface within a Claude conversation, and the host client automatically provides it with shadow tokens as CSS custom properties. The one that suits her is `shadow-hairline`. It is a single shadow with this value:

```
0 1px 2px 0 rgba(0, 0, 0, 0.05)
```

The other three shadow tokens, `shadow-sm`, `shadow-md` and `shadow-lg`, each stack two layers at `0.1` black opacity, while `shadow-hairline` has one layer at `0.05`. Yuki references it in her stylesheet as `var(--shadow-hairline)` instead of retyping the numbers, which helps her rows feel native to Claude.